Two worries keep coming up for Oleg, a site reliability engineer running an agent for many users. One runaway conversation could disturb everyone else's, and starting a fresh container for each new chat would make users wait.

The Kubernetes tier of the Claude Cookbook recipe "Hosting your agent" answers both for a Python Claude Agent SDK agent. The first answer is pod-per-session routing. Requests travel gateway → Redis → pod, so each session (one conversation) has its own pod and its own blast radius. The second is a standby pool of pre-warmed pods, which means new sessions don't pay cold-start latency.

Neither piece changes the agent, whose image and HTTP interface match the Docker and Modal tiers. The manifests and gateway are in `hosting/kubernetes/`, and Oleg's team operates the cluster, the gateway and Redis.